Before the server certificate on your tunnel host runs out, someone on your side has to notice and act, because watching expiry and renewing in time fall to the operator. For MCP tunnels on Claude Platform (research preview) under Docker Compose, the tool depends on the install flow. A manual install is renewed by signing a replacement `data/tls.crt` with `openssl` and the CA you already have. An install with programmatic access, where the setup component authenticates through Workload Identity Federation, is renewed with that component's `renew-cert` command.